**Content and token counts in Claude Platform OpenTelemetry traces**

*I'm new to tracing. Before I build dashboards on OpenTelemetry data from Claude Platform, is there anything defined about content in traces, or about how tokens get counted?*

Yes, both are defined. Claude Platform's OpenTelemetry support has content modes, and those modes come with limits. Separately, it has rules for token counting. For your dashboards, that means two checks up front. First, learn which content mode you are using and what limits apply to it. Second, read the token counting rules before you add up token figures from traces, so that your totals follow the platform's rules and not a guess. The OpenTelemetry overview on platform.claude.com describes the modes, limits and counting rules, along with example traces.